**`ToolSchema` in the MCP Kotlin SDK**

`ToolSchema` declares the input schema of a tool in the Model Context Protocol (MCP) Kotlin SDK, shown here for version 0.16.0, and is passed as `inputSchema` to `server.addTool`. Its `properties` argument is a JSON object made with `buildJsonObject`, in which every parameter has its own `putJsonObject` block containing a `type`, such as `"string"` or `"number"`, and a `description`. Its `required` argument lists the names of the mandatory parameters.

```kotlin
inputSchema = ToolSchema(
    properties = buildJsonObject {
        putJsonObject("state") {
            put("type", "string")
            put("description", "Two-letter US state code (e.g. CA, NY)")
        }
    },
    required = listOf("state"),
)
```